**Immediate and background deletion of a Claude Tag channel's data**

Sessions, transcripts, memory, routines and published artifacts that belong to a Slack channel in Claude Tag are deleted in the background when the channel is removed. That background work follows the first step, in which the channel's stored settings and Bundle Targets are deleted right away. All of these losses are permanent. The request that triggers them is `DELETE /v1/organizations/claude_tag/slack_channels/{id}`, the beta Claude API endpoint called Remove Slack Channel.